A front-end developer has Claude Code print part of a stylesheet with a shell command and then change it. She used to add "read the file first" to her prompts to get the edit through. She has also seen edits fail after her formatter rewrote a file in the meantime.

Claude Code 2.1.89, from April 1, 2026, dealt with both. The `Edit` tool was changed to work on files that had been viewed through `Bash` with `sed -n` or `cat`, without a separate `Read` call beforehand. Those two commands are the ones named, so her extra instruction is unnecessary for them.

The Bash tool also began warning when a formatter or linter command modifies previously read files. The warning is there to prevent stale-edit errors.